# Reference card: opaque, nullable, and reserved fields in an Inference hooks prompt frame

Anthropic sends a prompt frame, a JSON body with `"type": "prompt"`, to a Claude Enterprise organization's AI security server before inference starts on a request governed by Inference hooks. Several of its fields call for restraint in how a server reads them.

**Opaque: use as whole values**

- `request_id` is a string that identifies a single frame for correlation. It equals the `webhook-id` header, one of the `webhook-*` signature headers that are sent once the organization has a signing secret.
- `tenant_id` identifies the organization that the request belongs to.
- `session_id` identifies the conversation, when one exists. Don't parse it. On Claude Code requests the client asserts it, and it is best-effort.

**Nullable: plan for a missing value**

| Field | Meaning when set |
| --- | --- |
| `tenant_id` | Organization identifier |
| `session_id` | Conversation identifier |
| `model` | Public model identifier, such as `claude-sonnet-4-5` |
| `actor.id` | Stable account identifier, such as `user_01AbCd...` |
| `actor.email_address` | The user's email address |
| `actor.groups` | Entries like `{ "name": "Finance" }` |

A null or absent `groups` means the groups aren't known, which differs from an empty list, meaning that the user is in no groups.

**Reserved: depend on nothing**

`metadata` is an extension map with string keys and string values. It is empty today. The server should behave correctly if the field is left out, included, or filled with keys it has never seen.

**Descriptive: who and where**

`actor.type` is `"user"`, and `actor` is discriminated on that value. `source` has two parts: `application` for the Claude product (for example `claude-ai`) and `client` for the kind of app (for example `web`).